# Troubleshooting program access in the Claude Console

These entries cover programs that Anthropic issues to an organization, such as its verification programs, when they fail to work for a Claude Console workspace. A grant is what the organization has once Anthropic has issued it one of these programs.

**Symptom: the Grants page is missing.**
There are two possible causes. The organization may not have a grant yet, or you may not be an organization Admin. Contact your Anthropic account team or your organization's admin.

**Symptom: a workspace shows as inactive.**
Look for a requirement of the program that the workspace does not meet. Open the workspace, select "Manage," then "Programs," and check the Qualifications panel for anything unmet. Fix every unmet requirement listed there and try again.

**Symptom: assigned workspaces have lost access, and the grant is over its seat limit.**
Some programs have a seat cap. While the organization exceeds it, the assigned workspaces are without access, and they stay that way until the organization is back under the limit. Lower the number of members counted toward the grant, then check again.

**Symptom: the program does not work with the default Console workspace.**
Certain programs do not permit assignment to the default workspace. If the default workspace isn't working, assign another existing workspace or create a new one.

The four causes sit at different levels. A missing Grants page concerns the organization's grant or your role, and an exceeded seat cap concerns the grant's member count. An inactive status or a default-workspace restriction concerns one particular workspace.